# How to write a Claude Code plugin eval case by hand

Letting Claude write cases with `claude plugin eval init` is the recommended path. These steps are for authors who want to write one themselves, on Claude Code v2.1.269 or later.

**1. Create the template.** From the plugin root:

```bash
claude plugin eval init --bare first-case
```

This writes a placeholder `prompt.md` and one placeholder grader, `graders/criteria.md`, under `evals/first-case/`. It runs nothing.

**2. Write the prompt.** The body of `prompt.md` is the message Claude gets in every run. Pick a request one of your skills should handle, word it as a user would, and don't name the skill. The frontmatter accepts `max_turns`, `timeout_seconds`, `model`, `tags`, and `allowed_tools`. For a skill that drafts commit messages:

```markdown
---
max_turns: 10
allowed_tools: [Read, Glob, Grep, Skill]
---

Write me a commit message for this change: I renamed getUser to fetchUser and updated the three call sites.
```

**3. Write the rubric.** Every file in `graders/` is one check applied after the run. Fill `criteria.md` with concrete conditions for the judge model, the second model that grades the reply:

```markdown
---
type: llm
---

PASS if <what a correct response contains>.
FAIL if <what a wrong or missing response looks like>.
```

**4. Check that the skill fired.** Create `graders/skill-fired.md`, substituting the skill's directory name under `skills/`:

```markdown
---
type: tool_used
tool: Skill
input_match: '"skill"\s*:\s*"(?:[\w-]+:)?your-skill-name"'
---
```

One invocation during the run is enough to pass, whether by the bare name or as `plugin-name:skill-name`.

**5. Run it.** Execute `claude plugin eval .` from the plugin root. Runs and judge calls count against your plan's usage or API bill.